A senior accountant needs to test purchasing controls for only the last three months of 2024, while a colleague needs the whole year for IT controls. Neither knows how to state the time span in the request.

The SKILL.md file of the sox-testing skill, part of the Finance & Accounting plugin in Anthropic's anthropics/knowledge-work-plugins repository, gives this usage:

```
/sox <control-area> <period>
```

Its argument hint reads `<control area> [period]`. The first argument picks the area of controls to test. The second is the testing period, written like `2024-Q4` for a quarter, `2024` for a year or `2024-H2` for a half year. The two requests therefore look like this:

```
/sox p2p 2024-Q4
/sox itgc 2024
```

Here `p2p` means procure-to-pay and `itgc` means IT general controls. Qualified financial professionals should review the resulting workpapers before use in audit documentation.